Nothing changes in how a session names its environment when tools move to your infrastructure: it passes `environment_id=env_...` just as it does for cloud. Three things come first. You need that `env_...` ID, obtained by creating an environment with `config: {type: "self_hosted"}`. You need an environment key from the Console. You also need a running worker, either `ant beta:worker poll` from the CLI or `EnvironmentWorker.run()` from the SDK. Together these steps produce a Claude Managed Agents self-hosted sandbox.